# Decision guide: when Ask Aya answers and when it refers a worker to a person

Ask Aya is an AI support tool built on Claude by the National Domestic Workers Alliance (NDWA), which represents nannies, house cleaners, and home care workers. In a Q&A with Anthropic, Laura Liibbe, NDWA's senior director of product, explained how the tool handles questions that AI should not answer at all. The limits are called guardrails, and Liibbe said they are one of the biggest product topics NDWA discusses with its worker council. The test she described asks "what can we address with really solid information, and where does it need to be a human?"

Her examples sort into three situations.

**Might the person need an attorney?** NDWA makes sure Ask Aya does not give significant input in that case.

**Is the question about immigration?** NDWA has carefully guard-railed what the tool answers on this subject. It refers people to human entities that NDWA trusts instead.

**Has the worker reached a point in a high-stakes situation?** Ask Aya can give a referral in the chat and point to NDWA's fully staffed worker experience team. In Liibbe's wording, the tool can say, "this is a referral, but also contact our team for 1:1 help." NDWA then connects with individuals based on those referrals.

In the same conversation, Chief Strategy and Impact Officer Alistair Stephenson listed the areas where NDWA was exploring additional features for the day-to-day reality of care work. They included tools for documenting hours, understanding pay, preparing for hard conversations, contracts, benefits navigation, career growth, and on-the-job decision support. He presented these as features under exploration when he was asked what was next for Ask Aya.